A video-game studio produces enormous branching dialogue scripts for side quests, and responses keep hitting the output ceiling before the script ends. Nobody needs the result instantly.

The Message Batches API can raise that ceiling to 300k output tokens through a beta header:

```
output-300k-2026-03-24
```

It works only on certain models: Claude Opus 5.5, Opus 5, Opus 4.8, Opus 4.7, Opus 4.6, Sonnet 5.5, Sonnet 5, Sonnet 4.6 and Haiku 5.5. The studio's current model, Claude Opus 4.5, isn't on that list; its max output is 64K on the synchronous Messages API. Opus 4.5's recommended replacement, Claude Opus 5.6, isn't listed either, so the studio would pick a listed model for this job. The higher limit applies to batch requests, not synchronous calls, and Batch API requests are also 50% off.